An agent that clicks through a legacy desktop scheduling program worked on Claude Fable 5.1. Pointed at Claude Fable 5.2 on the Claude API, it gets a 400 error before doing anything.

Its `tools` array still declares the earlier computer use tool. An entry of type `computer_20251124` returns a 400 error with Claude Fable 5.2 on every platform except Amazon Bedrock. The replacement is the `computer_toolset_20260801` toolset: drop the beta header and send the entry with no `name` and no display dimensions.

```json
{"type": "computer_toolset_20260801"}
```

The agent loop must also be updated for the toolset.

Amazon Bedrock is the exception. There, Claude Fable 5.2 and Claude Mythos 5.2 accept the earlier tool. With the InvokeModel API, include this in the request body:

```json
{"anthropic_beta": ["computer-use-2025-11-24"]}
```